The Android versioning and compatibility reference in the Zoom plugin's Meeting SDK skill (anthropics/knowledge-work-plugins) comments on odd page titles in Zoom's Meeting SDK Android docs. Some titles carry suffix artifacts, for example `| MSDK | And`. According to the reference, these point to inconsistencies in how the docs were generated and do not signal functional API differences.